**Q: New to this! I copied my Key from the Foundry portal. Where does it go in a request, and is it fine to leave it in my repo's config file for now?**

With API key authentication on Claude in Microsoft Foundry, you send the key in either the `api-key` header or the `x-api-key` header; both are accepted. If you use an Anthropic SDK, give the key to the SDK's Foundry client instead of setting the header yourself. As for the repo, don't. Never commit the key to version control or share it publicly, because anyone who has it can make requests to Claude through your Foundry resource. The SDK's Foundry client can read it from the `ANTHROPIC_FOUNDRY_API_KEY` environment variable, which keeps it out of your code.